**`/plugin marketplace add` with a directory path**

Given a filesystem path, the Claude Code command `/plugin marketplace add` adds a plugin marketplace that is kept in a directory on a shared filesystem. A marketplace is a `marketplace.json` catalog of plugins that users can install. Run the command in a Claude Code session:

```text
/plugin marketplace add /Volumes/shared/claude-plugins
```

The user needs read access to that path.